The cold outreach email example in Tribe AI's Brand Voice plugin for Claude Cowork, written for a fictional B2B SaaS company, credits three voice attributes for its enforced rewrite. It is Confident because it leads with a bold claim and specific data instead of "I think our product could be". It is Data-driven because concrete numbers (23%, 18%, $12M, all illustrative) replace the vague "more productive". It is Direct because it gets to the point immediately and drops "I wanted to reach out".